**Claude sign-in scopes: are `openid`, `email`, and `profile` independent of each other?**

No. Two of them depend on the third. In signing in with Claude (beta), `openid` is what gets your app an ID token, the token that identifies the person who signed in. The other two only add to that token: `email` contributes the person's email address, and `profile` contributes their name. Each of them therefore needs `openid` in the same request.

| `scope` value | What the ID token gives you |
| --- | --- |
| `openid` | Who signed in |
| `openid email` | Who signed in, with their email address |
| `openid profile` | Who signed in, with their name |
| `openid email profile` | Who signed in, with both |